**Q: I'm new to the Litigation Counsel plugin (`litigation-legal`) in Anthropic's claude-for-legal repo, and I expected demand letters to sit inside `matters/`. Why do they get their own folder?**

A: The plugin gives three reasons for keeping `demand-letters/` apart from `matters/`, the folder for tracked matters.

First, plenty of demand letters never become tracked matters. Small-dollar payment demands and routine collections don't need a row in the matter log.

Second, the workflow has one shape for every letter (intake → draft → send → checklist), whether or not the letter later turns into a matter.

Third, nothing is lost when a letter does become a matter. The matter's `matter.md` file cross-links back to the letter's folder, so the drafting history stays with the letter.